How many built-in tools are on when a developer includes the toolset and configures none of them? In Claude Managed Agents (beta), all eight are: the shell tool `bash`, the file tools `read`, `write`, `edit`, `glob` and `grep`, and the web tools `web_fetch` and `web_search`. The last two are unavailable on Amazon Bedrock. This all-on default comes from a single item in the agent's `tools` list at creation time, whose type is `agent_toolset_20260401`:

```json
"tools": [{ "type": "agent_toolset_20260401" }]
```